**Q: We already deploy managed settings for Claude Code to every laptop. Now that we're adopting the Enterprise Admin Console, should we just leave them in place alongside it?**

A: Keep a computer's managed settings only if you need something that the console can't set. If you do keep them, add your organization's ID to them as `forceLoginOrgUUID`:

```json
{
  "forceLoginOrgUUID": "xxxxxxxx-xxxx-xxxx-xxxx-xxxxxxxxxxxx"
}
```

The computer then follows your console too, and refuses other organizations.

One exception applies. On a computer that sets `forceLoginOrgUUID`, Claude Code doesn't start a session that has an Anthropic API key. If developers need one, name your organization in `allowedAdminConsoleOrgUUIDs` instead, which requires Claude Code 2.1.336 or later.